# Decision Guide: Where Does This Zoom Variable's Value Come From?

The Zoom plugin, a partner-built Claude plugin in the anthropics/knowledge-work-plugins GitHub repository, has an environment variables hub that records where the value of each common Zoom `.env` key is found. This guide covers the SDK (software development kit) and webhook keys. Start from what you are building.

**Are you using the Meeting SDK or an SDK-based product?** The keys are `ZOOM_SDK_KEY` and `ZOOM_SDK_SECRET`. Look in Zoom Marketplace under the SDK app credentials.

**Is it the Video SDK or the UI Toolkit?** Both products are served by `ZOOM_VIDEO_SDK_KEY` and `ZOOM_VIDEO_SDK_SECRET`, which the hub places in Zoom Marketplace under the Video SDK app credentials.

**Does the integration handle webhooks or validate events?** The hub's entry reads `ZOOM_WEBHOOK_SECRET` / `WEBHOOK_SECRET_TOKEN`. Open Event Subscriptions in Zoom Marketplace and take the Secret Token.

**Are you setting up the Probe SDK?** For its four keys the hub names origins other than Zoom Marketplace, in two groups.

- For `PROBE_JS_URL` and `PROBE_WASM_URL`, use the Probe SDK assets hosted by your app or by your CDN (content delivery network). Bundler output paths can supply the values instead.
- For `PROBE_DOMAIN` and `PROBE_CONNECT_TIMEOUT_MS`, consult product policy and the Probe SDK diagnostics configuration.

The first three branches all lead to Zoom Marketplace, each to a different area: SDK app credentials, Video SDK app credentials, and Event Subscriptions. The Probe SDK branch leads to hosted assets, bundler output, policy and diagnostics configuration.